Mei is a data analyst who rarely touches JavaScript tooling. Her AI coding agent has just generated a folder full of files for an interactive widget, and she doesn't know how to start the thing.

The project is an MCP App, an interactive UI application for the Model Context Protocol (MCP), scaffolded with the `create-mcp-app` skill. It needs Node.js 20 or higher and runs with three npm commands: install, build, then serve. On macOS or Linux she chains them like this:

```bash
npm install && npm run build && npm run serve
```

In Windows PowerShell the separators are semicolons:

```powershell
npm install; npm run build; npm run serve
```

Mei may need to change into the app folder before running these commands, so she checks her terminal's current directory first.